Legacy Zero Data Retention (ZDR), when a company also has a Business Associate Agreement (BAA) with Anthropic, changes where Enterprise Frontier Safeguards (EFS) gets set up. On Claude Models on Google Cloud (Anthropic managed), such a company uses the beta EFS feature in a new organization. It shouldn't confirm that its current organization is free of protected health information (PHI), and that applies to both channels: the Verification Portal and the Anthropic account team.